For work on an Android app's user interface, Claude can draw on three tools named `ui-query`, `ui-action` and `ui-capture`. They sit in the same 14-tool set as two further entries, `cache` and `rtfm`, which close out the tool list. That set belongs to Replicant MCP, the Claude marketplace plugin that automates UI interactions through accessibility services and captures screenshots.